A contractor named Tomasz inherited a mobile app for a yoga studio. Its code passes a set of named settings to the meeting library and branches on the numbers that come back. He is about to move to a newer release of that library and wonders whether those names and numbers will still mean what they did.

The Zoom plugin for Claude gives two pieces of advice for the Zoom Meeting SDK React Native wrapper in its version drift guidance. First, reconfirm option names on each wrapper upgrade. Second, treat returned numeric meeting codes as versioned behavior. Both follow from the fact that the wrapper and the native SDKs evolve.

For Tomasz, this means checking every option name his app passes against the new version, and checking his handling of each numeric meeting code for that version as well.